**How to choose a spoken language in Claude**

Claude has two features that take speech. Voice mode lets you talk with Claude, and dictation lets you speak your prompts. The steps for setting a language depend on the device, so begin by checking which feature runs where. Claude for iOS and Claude for Android support both voice mode and dictation. Voice mode also works in Claude Desktop and on the web.

**On the web or in Claude Desktop (voice mode language)**

1. Open Settings.
2. Go to Capabilities, then Voice.
3. Pick your language under Spoken language.

The full path is Settings > Capabilities > Voice > Spoken language. Anthropic also gives an alternative path for the same choice: Settings > General > Voice > Language.

**In Claude for iOS or Android (voice mode or dictation language)**

1. Open Settings.
2. Go to Voice and dictation.
3. Find the heading for the feature you want, either Voice mode or Dictation.
4. Choose Language under that heading.

Suppose you use the Android app and want to speak prompts in a language other than English. You would open Settings > Voice and dictation and use the Language option under Dictation. For spoken conversation on the same phone, the Language option to use is the one under Voice mode.

These paths come from Anthropic's Claude changelog entry of December 17, 2026, which announced that both features now worked in more languages, in beta on all plans.